**Q: We run Windows, Mac and a few Linux machines. How do I control whether Microsoft 365 sign-in goes through the browser or the operating system?**

Set `microsoftAuthBroker`, a managed-configuration key of Claude Desktop on 3P (third-party deployments) available since version 1.19367.0. It takes one of three values:

- `auto`, the default, uses the OS identity broker and otherwise the browser.
- `disabled` uses the browser only.
- `required` fails without the broker.

The OS identity broker is Web Account Manager on Windows and the Company Portal SSO extension on macOS. Linux has no broker, so `required` is not supported on your Linux machines. Before choosing `required` elsewhere, update all devices, because an older app version treats it as `disabled` and signs in through the browser.